A developer who wants to give Claude tools on Vertex AI can find lessons on tool functions and schemas, message blocks, and returning tool results in Claude Academy. The same set of lessons handles multi-turn conversations with tools, working with several tools, the batch tool, tools for structured data, and the text edit and web search tools. It is the "Tool use with Claude" module in the course "Claude on Google Cloud".